Matter workspaces, as handled by the launch-review skill in the product-legal plugin of Anthropic's claude-for-legal repository, are disabled by default for in-house users, and practice-level context is used instead. When they are enabled and no matter is active, Claude asks which matter applies; the user runs `/product-legal:matter-workspace switch <slug>` or says `practice-level`. The active matter's `matter.md` is then loaded, and outputs are written to:

```
~/.claude/plugins/config/claude-for-legal/product-legal/matters/<matter-slug>/
```

Another matter's files are never to be read unless `Cross-matter context` is `on`.